A persistent 404 for a Claude Tag Slack channel identifier that used to work can mean the channel now has a different one. That happens when the channel was removed and then set up again, and it can happen to a channel that is not configured; otherwise the value holds steady while the channel stays set up. Querying by Slack's identifiers recovers the current value, which is the `slch_`-prefixed `id` in the Anthropic Terraform provider's `anthropic_beta_claude_tag_slack_channels` data source.

```hcl
data "anthropic_beta_claude_tag_slack_channels" "lookup" {
  slack_workspace_id = "T0123ABCD"
  slack_channel_id   = "C0456EFGH"
}

output "current_ids" {
  value = data.anthropic_beta_claude_tag_slack_channels.lookup.items[*].id
}
```